**Briefing: access, changes and data handling in the Bitsight plugin for Claude**

*Subject.* The Bitsight plugin in the Claude marketplace answers plain-language questions about security ratings, vendor risk, findings, alerts and threat intelligence. It relies on the user's existing Bitsight access. The connection runs through the Bitsight MCP server, which links Claude to the organization's Bitsight data.

*Whose permissions apply.* According to Bitsight's listing, the server acts under the user's own identity. Three kinds of Bitsight limits are respected: role-based access controls, access groups and subscriptions. The stated result is that the server never reaches data that the user isn't already entitled to see.

*How changes are controlled.* Operations that write to Bitsight need the user's approval. Creating an alert and updating a vendor record are two examples. For such an operation, the exact action and parameters are displayed first, and it runs only once the user has explicitly confirmed it.

*What happens to the traffic.* The listing makes two statements about data handling, both about Bitsight's own practice. Bitsight does not store API responses, and Bitsight does not use MCP traffic to train AI models.

*Summary.* What a user can reach is bounded by that user's Bitsight entitlements, and writes wait for explicit confirmation. The identity, storage and training points are Bitsight's claims as given in its marketplace listing.